**The secondary release manager during MCP's cycle overlap**

The secondary release manager has two jobs during the two-month overlap between Model Context Protocol (MCP) release cycles, according to SEP-3398, the process proposal accepted 2026-10-14. This person keeps supporting stabilization of the current specification release and at the same time acts as primary release manager for the following cycle, leading its planning together with the incoming secondary. The outgoing primary does not step away during the overlap and remains accountable for the current release through publication.